**Debugging and JSON control for Go callers**

To find the request identifier on a failed API call, Go code reads `RequestID` from the API error, a field present since `anthropic-sdk-go` 1.5.0 (2025-07-03). That release also brought debug logging through a helper and a way to handle null slices and maps. Control over HTML escaping in JSON followed in 1.8.0 (2025-08-08), and the Anthropic Go SDK's 1.20.0 release (2026-01-29) contributed the helper named `param.SetJSON`.